A compliance API key kept in the `ANTHROPIC_COMPLIANCE_API_KEY` environment variable can authenticate a group lookup on the Claude API as a Bearer token. Although `x-api-key` appears among the endpoint's headers as an optional string, Anthropic's sample call to Get Compliance Group leaves it out and uses `Authorization` instead:

```bash
curl https://api.anthropic.com/v1/compliance/groups/$GROUP_ID \
    -H 'anthropic-version: 2026-10-21' \
    -H "Authorization: Bearer $ANTHROPIC_COMPLIANCE_API_KEY"
```